# Code review: a file exporter for Claude Desktop on 3P logs

**The change.** A teammate wants the OpenTelemetry Collector to store the logs exported by Claude Desktop on third-party (3P), and submits this configuration:

```yaml
exporters:
  file/claude:
    path: /var/log/claude-otlp/logs.jsonl
service:
  pipelines:
    logs:
      receivers: [otlp]
      exporters: [file/claude]
```

**Comment 1, blocking: there is no `rotation` block.** As written, the collector empties `logs.jsonl` each time it starts. Please add three settings. `max_megabytes` is the size at which a new file begins, `max_backups: 0` means the number of earlier files is unlimited, and `max_days` is the number of days after which earlier files are deleted.

**Comment 2: the exporter list replaced what was there.** `file/claude` is meant to be added to the logs pipeline alongside the exporters already configured, so restore them in the list.

**Comment 3: the name `file/claude` does not filter anything.** The files will contain every log that this pipeline receives, including logs sent by other applications.

**Comment 4: check who sees the data.** Claude Desktop's records identify the user. If `otlpContentCapture` (the content capture setting) is on, they also include things like the text people type and Claude's answers. The existing exporters in this pipeline get that same content. Restrict the folder to the collector's account and the people who analyze the files.

**Suggested revision:**

```yaml
exporters:
  file/claude:
    path: /var/log/claude-otlp/logs.jsonl
    # Without rotation, the collector empties the file each time it starts.
    rotation:
      max_megabytes: 100  # start a new file at this size
      max_backups: 0      # no limit on the number of earlier files
      max_days: <days>    # delete earlier files after this many days
service:
  pipelines:
    logs:
      receivers: [otlp]
      exporters: [file/claude]  # plus your existing exporters
```